Claude quoted last year's membership fee in a reply that Karim drafted for a gym customer. He had set up a workspace in the Claude app eight months earlier, uploaded the price list and class timetable, and never touched those files again.

That workspace is a project, and the uploaded files are its knowledge base, which Claude references in every chat within the project. Outdated documents there can lead to outdated responses. The fix is to review and update project knowledge periodically. Karim opens the project's main page, looks on the right side under "Context" or "Files", checks which documents no longer reflect the gym's prices and schedule, and adds the current versions with "Add" or "+". In a project shared on a Team or Enterprise plan, members with "Can edit" permission can also update the knowledge.